**Troubleshooting: Ruby requests to Claude time out under heavy concurrency**

*Symptom.* An application built on the Anthropic Ruby SDK works under light traffic, then raises `Anthropic::Errors::APITimeoutError` when many requests run at once through one `Anthropic::Client`.

*Possible cause.* The client sends requests over a pool of HTTP connections that belongs to that instance, and the default pool size is 99. A request that arrives while all of them are busy waits in line for the next free connection. The timeout clock includes that wait. With a short limit such as the one below, queueing can use up much of the allowance before the request is sent.

```ruby
anthropic = Anthropic::Client.new(
  timeout: 20 # seconds; the default is 10 minutes
)
```

*What to check.*

1. Count how many requests the application runs simultaneously through the client, and compare that number with 99.
2. Compare the configured `timeout` with the time a request needs plus the time it may spend queued. The value can be set on the client or per call with `request_options: {timeout: 5}`.
3. Remember that the SDK retries timed-out requests by default.
4. Look at traces. OpenTelemetry is supported: once the application has registered a tracer provider, the Ruby SDK produces one span for every request it sends, and those spans can be forwarded to an observability platform.

*What to keep.* Creating the client a single time per application remains the recommendation for most settings, and sharing it among threads is supported because client instances are threadsafe.